**What does `check_bounding_boxes.py` actually look for?**

Two kinds of problem. The script belongs to the pdf skill in Anthropic's anthropics/skills repository and runs against fields.json, the file that describes label and entry rectangles for a PDF form without fillable fields. First, it checks for intersecting bounding boxes, since boxes that overlap would cause overlapping text on the filled form. Second, it flags entry boxes that are too small for the specified font size, such as the `"font_size": 10` set inside a field's `entry_text`. It is run as `python scripts/check_bounding_boxes.py fields.json`, and the skill's FORMS.md guide says to fix whatever it reports before filling.